Whichever SDK language a team writes in, organization management on Claude Platform is available to it, provided the Anthropic SDK release dates from August 26, 2026 or later. Such releases expose the Admin API under the beta namespace as `client.beta.organization`. Someone working in a terminal uses the `ant` CLI and its `ant beta:organization` commands, and code without an SDK sends HTTP requests to paths under `https://api.anthropic.com/v1/organizations/*`.